`/usage`, `/stats` and `/insights` are usage reports in the Claude Code terminal. While the HIPAA configuration is applied to Claude Code (local mode) in a HIPAA-ready Claude Enterprise organization, all three are available and covered under Anthropic's Business Associate Agreement (BAA). Claude Code usage analytics is a different feature, and it is not available under that configuration.